**Worked example: from review complaints to a revised Etsy listing**

Suppose an Etsy seller wants to learn what customers are saying and then improve a product listing. The seller has added Review Replies for Etsy, a Claude marketplace plugin for writing review replies in one's own voice. Its marketplace page says that Claude reads recent reviews, drafts a polite answer to each, assists with bad ones, and shows what draws the most praise or complaint. The plugin comes with a Makebox connector, a link to an outside service, whose address is `mcp.makebox.ai`.

The seller first asks, "What do my customers say, and what are the common complaints?" That question matches the skill named `review-patterns`, which is intended for sellers who ask what customers say or who want review insights or common complaints. As described, it summarizes Etsy reviews under three headings: the things buyers praise, the things they complain about, and the things to fix in the listing or the packing.

Next the seller says, "Turn these reviews into a better description and an FAQ." This request fits `use-reviews-in-listing`, which is meant for sellers who want reviews turned into better descriptions or FAQs. Its description gives three ways of improving a listing from what buyers wrote: answering common questions, fixing unclear facts, and using the buyers' own words.

The two skills draw on the same material for different ends. The output of `review-patterns` is a summary, and it can point to packing problems as well as listing problems. The work of `use-reviews-in-listing` is aimed at the listing itself.